**How to open a hook script that reads a plugin settings file**

A Claude Code plugin can keep per-project settings in `.claude/plugin-name.local.md`, a markdown file with YAML frontmatter. These steps follow the advice in the plugin-dev toolkit's plugin-settings reference for the first lines of a hook that reads it.

1. **Point at the file relatively.** Write `FILE=".claude/my-plugin.local.md"`. A path like `/Users/alice/.claude/my-plugin.local.md`, fixed to one person's home directory, is listed as an anti-pattern. Quote variables wherever they are used: `echo "$VALUE"`, never `echo $VALUE`.

2. **Leave at once if the file is absent.** The reference calls this the quick exit pattern. It prevents errors when the plugin has not been configured and keeps the hook fast.

```bash
if [[ ! -f "$STATE_FILE" ]]; then
  exit 0  # Not active
fi
```

3. **Honor an on/off switch.** An `enabled: true` line in the frontmatter gives explicit control, letting a user turn the plugin off for a while without deleting the file.

4. **Fill in missing values.** A comparison such as `[[ $MAX -gt 100 ]]` fails when the field was never set and `MAX` is empty, so assign a fallback first: `MAX=${MAX:-10}`.

5. **Treat corruption gracefully.** When a field the hook cannot do without comes back empty, report it on stderr, clean up and exit 0 rather than crash:

```bash
if [[ -z "$CRITICAL_FIELD" ]]; then
  echo "Settings file corrupt" >&2
  rm "$FILE"  # Clean up
  exit 0
fi
```

A missing file, by contrast, needs no message, since it only means the plugin is not configured.